**Q: Undo in the Claude Code prompt box is Ctrl+U, right? Also, did the compaction warning move at some point?**

Ctrl+U was the undo key only briefly. Claude Code 1.0.44 (July 7, 2025) assigned prompt input undo to Ctrl+U, and version 1.0.45 (July 10, 2025) changed it to Ctrl+_ to avoid breaking existing Ctrl+U behavior. The new key matched zsh's undo shortcut.

The warning did move. Version 1.0.51 (July 11, 2025) increased the auto-compact warning threshold from 60% to 80%, so the warning appeared later than it had in earlier builds. That change concerned the threshold for the warning, and it was unrelated to the undo shortcut that changed a day before.